**Two messages for one missing project**

A law firm's records tool reads a Claude project's details, then deletes the project. The developer notices that the same stale ID produces one message on the read and another on the delete, and wonders whether two faults are involved.

In the Compliance API, both messages describe the same condition: the project ID does not exist or the project has been deleted. Each arrives as a 404 with the type `not_found_error`. The project detail, attachments, and collaborators endpoints return:

```text
No project is found with the provided id.
```

`DELETE /v1/compliance/apps/projects/{project_id}` returns:

```text
No project found with provided id, or it has already been deleted.
```

The tool should match on the 404 status and `error.type`, since messages might be reworded over time. The error can also appear for an existing project in the new projects experience.